**Q: dd-checklist skill: when to use it, and what triggers it?**

The description of `dd-checklist`, a due diligence skill in the private-equity plugin of Anthropic's anthropics/financial-services repository, names three occasions for it: kicking off diligence, organizing a data room review, and tracking outstanding items.

It also lists five trigger phrases:

- "dd checklist"
- "due diligence tracker"
- "diligence request list"
- "what do we still need"
- "data room review"

The phrases cover more than the start of a deal. "what do we still need" fits the job of tracking outstanding items partway through diligence, and "data room review" matches the second of the three occasions.